`usage.output_tokens_details.thinking_tokens` is a field in the Messages API response, added on May 27, 2026. It reports how many of the billed output tokens were extended thinking. No beta header is needed to receive it. In a streaming response the breakdown is delivered only on the final `message_delta` event, so earlier events do not carry it.